**The admin consent URL for Claude for Intune**

The admin consent URL is how a Microsoft Entra tenant admin grants consent for Claude for Intune, the managed version of Claude for iOS:

```
https://login.microsoftonline.com/{organization}/adminconsent?client_id=bb747f0e-002b-4882-9960-916fe00a2b90
```

The admin replaces `{organization}` with the tenant ID or domain, opens the URL, and selects "Accept". The browser may show a blank page afterward. That is expected, and the consent can be confirmed on the app's Permissions page in the Microsoft Entra admin center.